Discover is one of two phases in the openshell-policy design in anthropics/claude-quickstarts, which runs Claude Managed Agents tools in NVIDIA OpenShell sandboxes. It answers "what does this agent need?". The phase takes place in staging with proposals, an agent's requests for network rules, turned on. `grow` decides each proposal. `promote` and `shrink` then turn what sessions used into a diff of the profile's `policy.yaml`, which a person reads and merges.